With matter workspaces enabled, the marketing-claims-review skill in Anthropic's claude-for-legal product-legal plugin loads the active matter's `matter.md` file for matter-specific context and overrides. It writes its outputs to that matter's folder:

```
~/.claude/plugins/config/claude-for-legal/product-legal/matters/<matter-slug>/
```

The skill also tells Claude never to read the files of another matter, with one exception: when the `Cross-matter context` setting is `on`.